Own usage, the Claude traffic a company generates for itself, stays out of both customer groups when the company offers zero data retention (ZDR) to its end customers. It goes in a third workspace, account, project, or subscription, apart from the eligible group and the ineligible group. The exception is a company that plans to adopt Enterprise Frontier Safeguards: it uses a separate organization instead, so the traffic moves only once. A new organization might start without Legacy ZDR, so its setup is planned with the Anthropic account team before creation.